Where Claude is hosted decides which class a Ruby program instantiates from the Anthropic Ruby SDK. Microsoft Foundry calls for `Anthropic::FoundryClient`. On Amazon's side, Claude Platform on AWS has the beta `Anthropic::AWSClient`, while Amazon Bedrock is served by `Anthropic::BedrockMantleClient` or, for the `bedrock-runtime` path, `Anthropic::BedrockClient`. With Claude Models on Google Cloud, the Google managed offering uses `Anthropic::VertexClient` and the Anthropic managed offering uses `Anthropic::GoogleCloudClient`, which is also in beta.